Static analysis and dependency scanners that a team already uses make up the CI layer of a security stack that includes Claude's tools. They cover three things: language-specific rules, supply-chain checks, and policy enforcement. These scanners run alongside the security guidance plugin, the Claude Security plugin for Claude Code, Code Review (Team and Enterprise plans), and the managed Claude Security product (Enterprise plan), and the Claude Security plugin doesn't replace them.